Any token from your identity provider that satisfies your matching rules is accepted by `auth.claude.com`, so the rules should be as tight as your back end permits. For a Sign in with Claude (beta) app that authenticates with signed JWTs, you can match on the `sub` claim with **Subject pattern** or define claim conditions in **Advanced match options**. Both are set on the app's **Client authentication** tab in the Claude Console, after you choose an **Identity provider** or click **Register a new issuer** to add one.